**Claude Fable 5.2 capacity: rate limit and Priority Tier**

Claude Fable 5.2 differs from Claude Fable 5 in two ways that affect capacity. First, it has a rate limit to itself, apart from the limit that Claude Fable 5.1 and Claude Fable 5 draw on together. Second, it is unsupported on Priority Tier, while Claude Fable 5 is supported there. Look up the rate limits ahead of sending production traffic to `claude-fable-5-2`, and if the organization holds a Priority Tier commitment, plan capacity for the new model separately.